**Operations note: which message thread errors stay quiet, and which surface**

A Python service that sends the `thread` field itself on the Claude Messages API (message threads, beta `message-threads-2026-08-12`) absorbs some failures and lets the rest through. Knowing the boundary helps when reading its logs.

**Finding the code.** Catch `anthropic.APIStatusError` and look in `e.body` at `error.details.error_code`. A small `error_code(e)` helper does this defensively:

```python
def error_code(e: anthropic.APIStatusError) -> object:
    body = e.body if isinstance(e.body, dict) else {}
    return ((body.get("error") or {}).get("details") or {}).get("error_code")
```

An error with no code yields `None` and is always re-raised.

**Continue requests absorb four codes.** Here `code` is the helper's result and `replayed` is true when the last reply came from a replay, a resend of the whole conversation in a new thread:

```python
if code == "thread_unsupported_request" or (code == "thread_not_found" and replayed):
    threaded = False
elif code not in ("thread_not_found", "thread_already_continued", "thread_continue_in_flight"):
    raise
```

When nothing is raised, the turn carries on with a replay or with an unthreaded request.

**Create requests absorb one.** This holds for the first turn and for replays alike:

```python
except anthropic.APIStatusError as e:
    if error_code(e) != "thread_unsupported_request":
        raise
    threaded = False
```

The turn is then resent without `thread`. Any other status error on a create request reaches the caller.

**After `threaded = False`.** Nothing sets the flag back for that conversation. Each remaining turn calls `client.beta.messages.create` with `system` and `history + new_messages`, where `history` is the service's own copy of the conversation, and passes neither `thread` nor the beta. Request sizes will grow with the conversation from that point, which is expected. A log line wherever the flag flips makes the change easy to explain afterwards.